Teach For America piloted the exercises of AI Fluency for K-12 Educators, a Claude Academy course made in partnership with Anthropic. The pilots ran directly with teachers, and their purpose was to gather concrete feedback. Piloting was one part of the central role that Teach For America played in developing the course.